**Delivering an `InputRequiredResult`: standalone or over SSE**

`InputRequiredResult`, the incomplete response in Model Context Protocol proposal SEP-2322 (created 2026-02-03, Final), has two permitted delivery forms in the ephemeral workflow for tools without server-side state. A server MAY send it as a standalone response, or MAY send it as the final message on an SSE stream. Implementations are encouraged to prefer the standalone form. A server that uses an SSE stream MUST NOT send any message on that stream after the incomplete response message.